The Claude Code Migration Kit README tells teams to weigh a migration's cost figure against what the spend buys. By its account, most of the cost multiplier is the review topology, meaning the arrangement of review work in the process. In the kit's testing, that review was where the catches came from, and the README points to RUN-NOTES, the record of the kit's own test runs, in support.